**Q: I thought `@modelcontextprotocol/ext-apps` was purely a server library. Do I need a second package so my MCP App's UI can talk to the host?**

You don't, because `@modelcontextprotocol/ext-apps` covers both sides of an MCP App. The server-side helpers for registering tools and resources are imported from the `/server` path:

```typescript
import {
  registerAppTool,
  registerAppResource,
  RESOURCE_MIME_TYPE,
} from "@modelcontextprotocol/ext-apps/server";
```

On the client side, the package provides the `App` class, which handles communication between your UI and the host that renders it:

```typescript
import { App } from "@modelcontextprotocol/ext-apps";
```

In a typical TypeScript project, `server.ts` uses the first import and `src/mcp-app.ts` uses the second. Pay attention to the paths, since the server helpers come from `@modelcontextprotocol/ext-apps/server` while `App` comes from the package root.